A Skill listed through the public beta Anthropic Terraform provider has one of four origins. It may be resolved from an installed plugin (`"plugin"`), be a sample published by Anthropic (`"anthropic_example"`), be published by Anthropic as shared and read-only (`"anthropic"`), or be authored by the platform user and kept private to their workspace (`"custom"`). The `anthropic_beta_skills` data source records the origin in `type`, a string inside each item's nested `source` object.

```hcl
data "anthropic_beta_skills" "listing" {}

output "plugin_skills" {
  value = [for s in data.anthropic_beta_skills.listing.items : s.id if s.source.type == "plugin"]
}
```